**Q: We tuned a compaction prompt for our coding agent and it works great. Can we copy the whole context-management config over to a new research agent on the Claude API?**

Don't expect it to transfer. Compaction summarizes a long conversation, and its `instructions` string steers what the summary keeps. A coding agent and a research agent might both use compaction, but the `instructions` string that works for one won't work for the other.

The same holds for the other two primitives. Thresholds for tool-result clearing, which drops old re-fetchable tool output, need tuning per use case. So does your guidance on what the model writes to `/memories` with the memory tool. Different use cases get different value from the same primitive depending on parameters and prompts, so experiment with the research agent separately.